`created_at.*`, `updated_at.*` and `order` are parameters of Get chat messages (`GET /v1/compliance/apps/chats/{chat_id}/messages`), the Claude Compliance API endpoint for reading a Claude Enterprise chat. The first two are range bounds, where the asterisk stands for `gt`, `gte`, `lt` or `lte`, as in `created_at.gte`. The `order` parameter takes one of two values, `asc` or `desc`.